Two bug tickets land on the same morning for a tabletop campaign planner built on the Claude API. One says cache hits fall to zero whenever a game master opens a battle scene. The other says the effort setting seems to do nothing to how long Claude deliberates.

Both tickets lead to `budget_tokens`, the fixed reasoning budget of extended thinking (a deprecated setting for earlier Claude models). The planner raises that value for battle scenes, in the middle of a conversation. Because the value is part of the cached prompt, any change makes the cached messages miss, so it should stay the same for the whole conversation. As for the second ticket, with extended thinking it is the budget that sets the depth of thinking, so `budget_tokens` is the setting to adjust. The team can settle both by picking the budget when a campaign conversation starts and leaving it fixed.